Which predefined IAM role lets an identity both query cost data and turn on HIPAA readiness? On Claude Models on Google Cloud (Anthropic managed), two of the three predefined roles don't allow usage, cost, or Safety Cases API (beta) calls. Enabling HIPAA readiness, which can't be undone, also requires opening the Claude Console with the remaining role, in addition to active negotiated pricing and an organization without zero data retention. The role that covers these tasks is `roles/claude.admin`.